**My Zoom Team Chat app dies during OAuth with "Invalid redirect". What am I supposed to check?**

Compare the redirect URL your app sends in the token exchange with the one configured for the app in the Zoom Marketplace. The Team Chat OAuth troubleshooting guide in the Zoom plugin, a partner-built plugin in Anthropic's knowledge-work-plugins repository on GitHub, says these two must match exactly. The token exchange is the step where your app trades the authorization `code` for a token, and the redirect URL used there is the value to inspect. Put it next to the Marketplace setting and change one of them until they are identical. The guide handles "Invalid redirect" and a redirect mismatch under one heading, so this check applies to both.